**Q: Users keep chatting after I fire off a compaction request. Are those newer turns part of the summary, or do I need to hold on to them?**

Hold on to them. On-demand compaction on the Claude API (beta header `compact-2026-09-04`) summarizes the messages that were in the request, so turns taken after you sent it aren't covered. Place them, unedited, after the `compaction` block; the API hands Claude every message following the block without changes. Compaction in the background is built on this behavior.

You may end up with two `assistant` messages back to back: the one holding the block, then a reply that arrived while the summary was being written. That sequence is fine, because the block is still first in `messages`.